**Q: My Claude Managed Agents session was waiting for approval of a tool call when my PHP process dropped. I reconnected and skip everything in the history as already seen. Can I ignore that old approval request too?**

No, a paused call still needs your answer after a reconnect. While listing history, look for tool-use events whose permission evaluated to `ask` (paused for your decision) and that have neither a confirmation nor a result. Answer those, as well as new ones arriving live. In PHP SDK 1.0.0+ (beta namespace):

```php
use Anthropic\Beta\Sessions\Events\ManagedAgentsUserToolConfirmationEventParams;

$client->beta->sessions->events->send(
    $session->id,
    events: [
        ManagedAgentsUserToolConfirmationEventParams::with(
            result: approve($event) ? 'allow' : 'deny',
            toolUseID: $event->id,
        ),
    ],
);
```

`$event` is the paused `agent.tool_use` or `agent.mcp_tool_use` event. You write `approve()` yourself: ask a person or apply your own rule, and deny when the run is unattended.